**Pinning with `served_version_id`**

Setting `served_version_id` through the Claude Enterprise Plugins API pins an organization-owned plugin to that version. Send it even when the version is already served:

```
POST /v1/organizations/plugins/{plugin_id}

{"served_version_id": "<the version's ID>"}
```

On a plugin that is already pinned, the request sets the pin through the API regardless of how it was set earlier. Later uploads are stored but not served. Unpinning is impossible, so each future build meant for members has to be promoted.